**What values does `oversized_image` accept in the Claude Messages API, and which one am I on today?**

*I've never set it, and my big screenshots go through fine.*

You're on `"downsize"`. The key belongs to `transformations`, an optional field on an image content block, and it decides the fate of an image that exceeds the model's limits. There are two behaviors:

- `"downsize"`: Claude shrinks the image automatically and processes the smaller version. Leaving the field out gives you this.
- `"error"`: the API refuses the request with a 400 `invalid_request_error` and does no resizing.

To opt an image into rejection, add this to its block:

```json
"transformations": { "oversized_image": "error" }
```

Your screenshots succeed because any that are over the model's limits get resized server-side without a failure.